Picture a claude.ai chat that started a session in the cloud, which in turn started another session. Deleting the chat through the Compliance API removes the first session and leaves the second, since only sessions started for the chat are covered. This matters to a Claude Enterprise organization removing a file, because a copy of the file held in the chat's session in the cloud is not deleted by the file-level endpoint, Delete file.